`default_config` and `configs` are the two keys of an `agent_toolset_20260401` entry that set a permission policy and disable web access in a Claude Managed Agents (beta) `sessions.update()` call. In the Python SDK:

```python
client.beta.sessions.update(
    session.id,
    agent={
        "tools": [
            {
                "type": "agent_toolset_20260401",
                "default_config": {"permission_policy": {"type": "auto"}},
                "configs": [
                    {"name": "web_fetch", "enabled": False},
                    {"name": "web_search", "enabled": False},
                ],
            },
        ],
    },
)
```

Here `default_config` carries the `auto` policy and `configs` switches off `web_fetch` and `web_search`. The session must be `idle`, and `tools` is a full replacement, so any other tool the session should keep is listed too.